**Why does my Claude API app stall after Claude asks for a tool?**

*I'm new to tool use. I send one request with my tools, Claude asks for one, and then nothing else happens. Shouldn't the answer just come back?*

A single request covers only the first step. A conversation with tools on the Claude API needs a loop in your own code: call Claude, run whatever tools it asked for, send the results back, and call Claude again. You keep going until a response arrives that requests no tools. That absence is the signal that Claude has finished its work and that the response you are holding is the final one for the user. Your app is stopping after the first pass, before Claude has seen any tool output.